An operations coordinator has watched three colleagues solve the same problem separately, each unaware of the others. Deepgram, the speech-model company that rebuilt its engineering on Claude, follows a practice of solving a problem once and shipping it as a skill. When a solution is reusable, it is written up as a `SKILL.md` file and placed in the shared `deepgram/agents` repository. The whole company can then use it and improve it. The practice isn't limited to code. Anthropic's case study says non-coding work at Deepgram runs the same way, with Slack messages turning into Asana tickets or incident investigations.